Three evenings into testing her library's reading-recommendation bot, a developer has a tidy script. It holds the system prompt and model name she found in the repository and sends each test question straight to the Claude API. The production bot, however, first looks up a patron's borrowing history, gives Claude a catalogue search tool, and retries failed calls.

The claude-api skill's eval workflow (`/claude-api build-eval`) treats this hand-rebuilt request as a mistake. An eval runner, the script that feeds each test input to the app, has to exercise the app's retry logic, tool wiring, context assembly and anything else that runs between an input arriving and Claude being called. Her script skips all of that code, so its scores describe a request that production never sends. The fix is to have the runner invoke the bot itself, for example through its real entry point.